After a team rename, Bao gives the company's Claude Code sign-in endpoint a new hostname. He edits `public_url` in his local `gateway.yaml`, commits it, and finds that the running containers still have the old value.

On ECS Fargate, Anthropic's worked AWS example for Claude apps gateway (not a supported production deployment) copies `gateway.yaml` into the image at build time. After changing `public_url`, Bao has to rebuild and push the image under a new tag, register a new task definition revision, and redeploy. The example's ECR repository has immutable tags, so an existing tag can't be re-pointed at a different image.

```bash
docker build --platform=linux/amd64 \
  -t "${ACCOUNT_ID}.dkr.ecr.${AWS_REGION}.amazonaws.com/claude-gateway:<version>" .
docker push "${ACCOUNT_ID}.dkr.ecr.${AWS_REGION}.amazonaws.com/claude-gateway:<version>"
aws ecs register-task-definition --cli-input-json file://claude-gateway-task.json
```

Before registering, he puts the new tag in the `image` field of `claude-gateway-task.json`. The OAuth client's authorized redirect URI also has to be `<public_url>/oauth/callback` for the new hostname.